Every string in a bilingual summer camp's codebase goes through a translation layer. That includes the note its desktop enrollment bot sends Claude about steps that never ran because an earlier step broke. Some days the note is in French, and on other days it just says "skipped".

That note has fixed wording. With the computer use toolset (`computer_toolset_20260801`) on the Messages API, Claude can send several `tool_use` blocks in one turn, called a batch action. After one of them fails, each later block is left unrun and answered like this:

```json
{
  "type": "tool_result",
  "tool_use_id": "toolu_01Xf5W1sD8Q9aBcJ7kLmN2pQ",
  "toolset_name": "computer",
  "is_error": true,
  "content": "Not executed: an earlier computer action in this turn failed."
}
```

The `content` must be exactly that text, so keep it out of the translation layer. The failed action itself gets a description of what went wrong. The browser use tool has its own, separate halt text.